**Four requests and three turns from one chat message**

Three `anthropic.session.turn` spans can come from a single user message to a Claude Managed Agents session. In an example OpenTelemetry trace, the first stops with `requires_action` and has a turn on another thread nested within it, and the last begins once the tool result arrives. Around them are four session event requests, namely a stream, a list and two sends, along with the `anthropic.custom_tool_use list_issues` span from the Anthropic SDK. All of it sits under the application's own root `SERVER` span, `POST /chat`.